**Calling a task-only MCP tool on a legacy connection**

Some MCP tools require task support. Over a legacy-era connection, the MCP Inspector's experimental `mcpdo` client refuses to run such a tool with an ordinary `tools/call`. Modern connections work differently: the decision to return a task belongs to the server, request by request, and the flag described here alters nothing in what is sent. For the legacy case alone, the fix is to request a task-augmented call by adding `--task`:

```bash
mcpdo @my-server tools/call --task start_job size:=large
```